**Q: I keep seeing an ActiveCampaign plugin mentioned for Claude. What is it actually for?**

The ActiveCampaign plugin is listed in the Claude marketplace and provides marketing automation, CRM (customer relationship management) and email marketing powered by ActiveCampaign. It lets a user manage contacts, campaigns, automations and deals from within Claude, and it also supplies AI-powered marketing insights. Its listing describes it this way: "Manage contacts, campaigns, automations, deals, and get AI-powered marketing insights — all from Claude." The plugin therefore spans both marketing work, such as email campaigns and automations, and sales work, such as deals in the CRM.